An advisor signed in to her firm's document store days ago, yet in today's chat the assistant has no way to reach it. She wants to know whether her login failed or something else is going on.

The prospect-intake skill in Anthropic's Claude for Financial Advisors plugin covers how Claude should read entries returned by `ListConnectors`, the connector registry check. The field to read is `enabledInChat`, not `connected`. An entry showing `connected: true` with `enabledInChat: false` is authenticated but switched off for this chat. In that case Claude is to tell the advisor that she can enable it in the chat, and not report the system as unconnected. The skill adds a second rule for incomplete entries: a missing or `null` `connected` value means unknown, not disconnected.